**Removing a group, and when the Claude API refuses**

While a directory is connected, an RBAC Group with source type `"scim"`, meaning one provisioned by an identity provider, is not deletable through the Claude API. Outside that case, getting rid of a group means sending `DELETE /v1/organizations/rbac_groups/{rbac_group_id}` with the group's ID. The operation is listed among the beta Organization endpoints as Delete RBAC Group.